**Q: A teammate told me I have to go through a consent step before Claude Code lets me use auto mode. I never saw one. Did I miss something?**

You probably didn't miss anything. Claude Code 2.1.152 (May 27, 2026) removed the opt-in consent requirement for auto mode, so your teammate is recalling how earlier versions worked.

A separate opt-in arrived a few days later for certain platforms. Claude Code 2.1.158 (May 30, 2026) made auto mode available on Bedrock, Vertex and Foundry for Opus 4.7 and Opus 4.8, and that release asked users to opt in by setting an environment variable:

```bash
export CLAUDE_CODE_ENABLE_AUTO_MODE=1
```